Teams that want to plan and optimize their WhatsApp Business messaging with Claude can find a plugin for that work in the Claude marketplace. Its listing names the topics it covers, from templates, opt-in and customer support to ecommerce, reporting and deliverability, along with Cloud API readiness, WhatsApp Flows and click-to-WhatsApp ads. Automations.app is the company behind it, and the plugin is called WhatsApp Business Skills.